If RNA counts sit in `rna.h5ad` and ATAC counts in `atac.h5ad`, rather than together in one MuData file, they can still feed a multiome analysis as long as the two objects end up with identical cells in identical order. After reading each file with `sc.read_h5ad`, the cell names are intersected and both objects are indexed by the result. Anthropic's bio-research plugin gives this route in its scvi-tools skill as the separate-AnnData alternative for MultiVI input.

```python
common_cells = adata_rna.obs_names.intersection(adata_atac.obs_names)
adata_rna = adata_rna[common_cells].copy()
adata_atac = adata_atac[common_cells].copy()
```